To give Claude access to tools in Slack, a Claude Enterprise organization attaches a named set of access to a workspace or a single channel. That set has its own instructions, GitHub repositories, loaded plugins, service credentials, and allowed or blocked domains. A script can edit all of these, and make the attachment, through the beta Claude Tag API, which manages Claude's Slack teammate feature. The named set is called a Claude Tag Bundle.